Availability of the tool runner, the SDK helper that automates Claude's tool-use loop, has two dimensions. By language, it is included in Anthropic's Python, TypeScript, C#, Go, Java, PHP, and Ruby SDKs. By platform, it is in beta on the Claude API, Amazon Bedrock, Amazon Bedrock (bedrock-runtime), Claude Platform on AWS, Claude Models on Google Cloud (both Anthropic managed and Google managed), and Microsoft Foundry.